**Q: What exactly was Claude asked to produce in the task Anthropic and Diode Computers set up? Input and output, please.**

The input was the documentation for a chip. The output was a full reference design for that chip, written in Zener, Diode Computers' domain-specific language for describing printed circuit board schematics. Anthropic's December 12, 2025 article describes this as an agentic task and lists what doing it correctly demanded. Claude had to read through many pages of documentation and understand dense technical writing and figures. It then had to write a full configurable schematic that expressed all of the chip's configurations and operating modes.